**`tool_choice` for JSON output through tool use**

The `tool_choice` parameter explicitly instructs Claude to use a given tool, and it is one of three requirements for getting JSON output through tool use. The other two are providing a single tool and writing that tool's name and description from the model's perspective. These requirements come from the evaluation answers in the Claude Cookbook guide "Retrieval augmented generation" (July 2, 2024), which was written for Claude 3-era models.